**Q: Is "admin" the same role everywhere when applying for EFS, or does each cloud want something different?**

Each platform names its own role for an Enterprise Frontier Safeguards (EFS, in beta) application:

- **Claude Platform:** You need the Organization Admin role in the organization that applies.
- **Claude Platform on AWS:** You need the Admin role in the Claude Console, which you select when you sign in from the AWS Console.
- **Claude Models on Google Cloud (Anthropic managed):** You need `roles/claude.admin` on the Google Cloud project whose Claude organization applies. That role lets you open the Console from Google Cloud.

All three platforms also require the Organization Admin role in each organization already linked in the Verification Portal, where the application is made.